**Q: Building a terminal tool in Go, and I'd like Claude's answer to appear as it's generated. Which event types should I match on?**

Match two types, one nested in the other. With the Anthropic Go SDK, switch on `event.AsAny()` and catch `anthropic.ContentBlockDeltaEvent`, the event that carries an increment (a delta) of a content block. Then switch on that event's `Delta.AsAny()` and catch `anthropic.TextDelta`, whose `.Text` field holds the new text.

```go
// stream comes from client.Messages.NewStreaming
for stream.Next() {
	event := stream.Current()
	switch eventVariant := event.AsAny().(type) {
	case anthropic.ContentBlockDeltaEvent:
		switch deltaVariant := eventVariant.Delta.AsAny().(type) {
		case anthropic.TextDelta:
			print(deltaVariant.Text)
		}
	}
}

if stream.Err() != nil {
	panic(stream.Err())
}
```

Events and deltas of other types match no case here, so they print nothing.